A freelance bookkeeper is trying out a Claude-powered email client on her laptop. Every week she types nearly the same request into the chat, asking for a payment reminder to one client, and she would rather press a button.

The Email Agent Demo in Anthropic's claude-agent-sdk-demos GitHub repository has a skill for this, called action-creator. Its file is at `email-agent/agent/.claude/skills/action-creator/SKILL.md`. The skill creates action templates: TypeScript files that each define a reusable operation specific to one user. When the user clicks the action in the chat interface, the email operation runs. The skill's description gives examples like hers: "send payment reminder to ACME Corp, forward bugs to engineering, archive old newsletters from specific sources". The demo is intended for local development only, so her personal laptop is the right place to run it.